Amara, a data engineer, tries to open a persistent connection to an MCP server from a remote Linux box. The background process that should hold the connection never comes up, and she is unsure where to look for the cause.

With the MCP Inspector v2, `mcpdo connect` automatically starts a daemon called `mcpdod`. The daemon's stderr goes to `mcpdod.log` in the daemon directory, and startup failures land there. That makes it the file to read first:

```
cat ~/.mcp-inspector/mcpdod.log
```

The path shown is the default. If `MCP_INSPECTOR_DAEMON_DIR` is set, the log is in that directory; otherwise `MCP_STORAGE_DIR` applies when set. The log also receives the secret-store warning, relevant on a host with no OS keychain, where mcpdo falls back to a `secrets.json` file that is plaintext unless a key is supplied. Each start recreates the log.